Anthropic's procedure-coding skill, found in the anthropics/healthcare GitHub repository, includes a fallback for setups with no CPT lookup connector. Claude is told to propose CPT codes from its knowledge of the current code set and to state that they are pending verification against the user's licensed CPT reference. The skill gives its reason in these words: "CPT descriptors are AMA-licensed and not bundled with this skill."